**A teammate told me that Claude batches always take a full day, so we've been avoiding them. Is that accurate?**

No, your teammate is quoting the ceiling as if it were the norm. With the Claude Message Batches API, the asynchronous way to process Messages API requests in bulk, most batches complete within 1 hour. The 24-hour figure is the maximum. For planning, expect the typical batch back inside the hour, but write your pipeline so that it still behaves correctly if a batch uses the whole 24 hours. Rather than assuming a fixed duration, check the batch's processing status periodically and read the results once it has ended.